Ranking accounts by signal strength is one way to prioritize a pipeline, and the signals can come from Crossbeam: partner deal activity, overlap populations and recent partner movements. Given a list of accounts configured beforehand, `ecosystem-powered-pipeline-prioritization` scans each for that ecosystem intelligence and then orders the list. It is one of six skills in Crossbeam Skills, a plugin offered through the Claude marketplace.